**Handling a failure that keeps coming back in a migration**

A failure that repeats across a language migration is traced to the rule that caused it instead of being patched case by case. The threshold is specific: one fix is acceptable, but after two further appearances of the same failure, Claude stops repairing individual cases. It documents the responsible rule, puts a rulebook amendment in the queue, and suggests regenerating the slice affected by that rule. Anthropic's Claude Code Migration Kit gives this instruction in its CLAUDE.md under the name "Recurring failures move upstream."